**What Claude's Shared chats window shows**

*Opened Shared chats in Claude's privacy settings and it just says "No shared content found." Is it broken? What should be there?*

It's working as intended. The **Shared chats** modal displays "No shared content found" when you have no shared chat snapshots, which are the copies of conversations that Claude creates when you share by link. Once you do have some, the modal lists three things for each chat: its title, the date it was shared, and its link. Users on Free, Pro, Max, or Ultra plans reach it from Settings > Privacy by clicking "Manage" next to **Shared chats** in the **Privacy settings** section.